**Q: Minimum error handling for async tool results on message threads? Python SDK.**

Every continue request that carries a late result (an async call's result, sent after the call ran on) needs a path for the 404 with code `thread_not_found`. Don't gate it on idle time: a thread you have just used can return it too. Message threads are in beta on the Messages API.

```python
try:
    reply = client.beta.messages.create(
        model="claude-opus-5-6", max_tokens=16000,
        messages=new_messages,  # late result first
        thread={"type": "continue", "previous_message_id": previous_id},
        betas=["message-threads-2026-08-12"],
    )
except anthropic.APIStatusError as e:
    body = e.body if isinstance(e.body, dict) else {}
    code = ((body.get("error") or {}).get("details") or {}).get("error_code")
    if code != "thread_not_found":
        raise
    reply = None  # replay next
```

After that error, send your own copy of the whole conversation, result included, in a new create request. This snippet handles only that one code.